Other non-root users on a macOS or Linux machine cannot reach the connection daemon that the MCP Inspector's `mcpdo` command starts (Inspector v2), because file permissions shut them out. Mode `0600` applies to the socket, the lock, the token file and the log, and mode `0700` applies to the directory around them, `~/.mcp-inspector` by default. Those files are `mcpdod.sock`, `mcpdod.lock`, `mcpdod.token` and `mcpdod.log`. This is a same-user boundary, so it does not stop root or processes with your UID. The Windows named pipe has no directory permissions around it and is guarded by the daemon's token.